Nadia, a data engineer at a weather analytics firm, was storing an access secret for Claude Tag when the connection timed out. She wants to know whether she can retry, and whether a success would prove that she typed the secret correctly.

Her request was Create Bundle Credential in Anthropic's beta organization API, which adds a credential to a Bundle, a Claude Tag configuration:

```
POST /v1/organizations/claude_tag/bundles/{bundle_id}/credentials
```

Retrying is fine. The request can be sent again after a timeout or a 5xx, because it returns 409 if the credential was stored. Success says nothing about whether the secret works, since the secret is not tried against the service. Nadia cannot read it back to check her typing either, as no response returns it.